A student building his first MCP server in Python ends `server.py` with these lines and then wonders how Claude Code is supposed to talk to it:

```python
if __name__ == "__main__":
    mcp.run()
```

In the MCP Python SDK (version 2, where `mcp` is created with `MCPServer("rooms")`), calling `mcp.run()` starts the server over stdio, short for standard input and output. An app such as Claude Code starts the server as a program on the same computer. The app sends the server messages through the server's standard input, and the server answers through its standard output.

One consequence matters as he keeps building. On a stdio server, only MCP messages can go to standard output, which is also where `print()` writes. Log lines belong in Python's `logging` module, which writes to standard error.